A lead engineer building a repository-maintenance agent keeps replies limited to about 16,000 tokens because she fears a bigger allowance will cost more. She wants evidence before changing `max_tokens`, the Claude API's cap on one response.

Anthropic measured it on an internal repository-task benchmark, one attempt per task, at each model's default effort on the Messages API:

| Model | `max_tokens` | Cut off | Solved | Cost per solved task |
| --- | --- | --- | --- | --- |
| Claude Opus 5.5 | 16,384 | 25% | 57.6% | $5.38 USD |
| Claude Opus 5.5 | 64,000 | 0% | 75.6% | $5.38 USD |
| Claude Fable 5.2 | 16,384 | 85% | 20.3% | $27.96 USD |
| Claude Fable 5.2 | 64,000 | 2% | 77.4% | $24.42 USD |

Costs are at list prices. The 16,384 rows average two runs, and the others are single runs. Compare within a model, since the two were measured separately. Setting 64,000 solved more tasks at equal or lower cost per solved task.